Which repair estimate was it? An auto body shop chain's developer sees that an Anthropic employee viewed one exchange from its Claude-powered estimate writer, and thousands of requests are candidates.

The notice is an `anthropic_access` event, which Access Transparency writes to the Compliance API Activity Feed for each human view of covered content. The answer is in its `resource_details.id` field:

```json
"resource_details": { "type": "message", "id": "msg_0ExampleExampleExample" }
```

This `msg_...` value is the same message ID that the Messages API returns in the `id` field of every response body. Joining `resource_details.id` against the shop's own logs identifies exactly which request was viewed.

The join works only if the application has been logging that response `id`. If the estimate writer discards it today, the developer should start saving it with each request's internal details so that later events can be traced.